**Q: Zoom Meeting SDK on Windows. Which header has the audio stuff?**

Open `SDK/x64/h/meeting_service_components/meeting_audio_interface.h`. According to the Zoom plugin's architecture guide for the Windows Meeting SDK, that header declares two interfaces. `IMeetingAudioCtrlEvent` is the event listener interface, with callbacks such as `onUserAudioStatusChange` and `onUserActiveAudioChange`. `IMeetingAudioController` is the controller interface, which holds the methods an app calls to act on audio, such as `JoinVoip` and `MuteAudio`. Reading this file is the first step in the guide's mute/unmute walkthrough, and the guide's listener header includes it with this path:

```cpp
#include <meeting_service_components/meeting_audio_interface.h>
```